An unverified link, call number or catalog ID has no place in a social studies citation; when a URL has not been checked during the session, only the archive and collection are named. A teacher in the middle of prep also gains nothing from search tips, alternate locations or procurement details, so those are omitted. Both rules come from `references/social_studies.md` in the `k12-lesson-plan-creation` skill (anthropics/k12-teacher-skills), which also has Claude confirm sources by web search where that tool is available.